The Claude Console is outside Anthropic's legacy zero data retention arrangement (Legacy ZDR). The exclusion applies to any usage in the Console, and the playground is explicitly part of it. An organization with Legacy ZDR is covered for eligible features of the Claude Messages and Token Counting APIs, but that coverage does not extend to prompts it tries out in the Console playground.